**Q: My avatar wears glasses in the source photo. For the QuickDesign segment where they're off, I can just say so in the prompt, right?**

No. The QuickDesign skill's UGC video pipeline (anthropics/claude-plugins-community), built on Seedance 2.0 reference-to-video, says it verified empirically that the reference image overrides action-description wording. A segment with a significant state change from the source, such as glasses off when the source shows them on, or mouth empty when it shows mouth full, must get a state-matched reference generated with the image model nano-banana-2, whatever the transition style. Otherwise, expect visible state breaks at cuts. Pure talking-head segments with no state change reuse the source reference. For borderline cases, the agent asks the user a one-line question in the plan summary before spending credit.